# Briefing: conflicting model defaults in the Long-Horizon Coding Agent Demo

**Subject.** Anthropic's riv2025-long-horizon-coding-agent-demo repository is an archived agent system that uses AWS Bedrock AgentCore and the Claude Agent SDK. Its LEARNINGS.md, written about deploying the project to a new AWS account, found four model references in the codebase, and they did not all agree.

**Findings.** The X characters below mask part of each ID.

| Location | Value |
|---|---|
| `Makefile` `DEFAULT_MODEL` | `us.anthropic.claude-opus-4-6-v1` |
| `bedrock_entrypoint.py` fallback | `us.anthropic.claude-opus-4-6-v1` |
| `src/config.py` constant | `us.anthropic.claude-sonnet-4-5-XXXXXXXXXX-v1:0` |
| `docker-compose.yml` | `claude-opus-4-5-XXXXXXXX` |

The first two matched each other. The constant in `src/config.py` departed from them in two respects: it named a Sonnet model where they named Opus, and it used a different ID format that included a `:0` version suffix.

The `docker-compose.yml` entry had a format problem. Its `claude-opus-4-5` ID was written in a non-Bedrock form without the `us.` prefix, and LEARNINGS.md states that this format is not valid for Bedrock cross-region inference profiles.

**Recommendation.** LEARNINGS.md calls for a single source of truth and names the Makefile's `DEFAULT_MODEL` as the canonical value. It offers two routes. One is to edit `src/config.py` and `docker-compose.yml` so that they match the Makefile. The other is to have `src/config.py` look the value up at runtime:

```python
os.environ.get("DEFAULT_MODEL")
```